**Q: Two tickets today on Claude Enterprise: one person can't use their computer from the Claude mobile app, and another can't set up a recurring task. Where do I look?**

For the first ticket, check **Remote control**, and see whether **Require Trusted Devices** needs the employee to verify the device. The same checks apply when someone can't use their computer from the web. For the second ticket, the setting is **Scheduled tasks**. These are found in Organization settings, but don't stop there: in both cases, check the organization setting and also the member's role. Both complaints are among the questions that helpdesks are most likely to get with unified Claude, the experience that merges chat and Cowork.